**How much extra does it cost to put something into Claude's prompt cache?**

*Before I enable prompt caching on the Claude API, I need to budget for it. Is storing a prompt charged at a flat fee?*

No, cache writes are billed per token, as a multiple of the model's base input token price. The multiple depends on the TTL (time to live, the lifetime of the cache entry). Tokens written with a 5-minute TTL cost 1.25 times the base input price, and tokens written with a 1-hour TTL cost 2 times that price.

Take Claude Opus 5.6, whose base input price is $4 per million tokens (MTok). A 5-minute write comes to $5 / MTok, while a 1-hour write comes to $8 / MTok. On Claude Haiku 4.5, at $1 / MTok base, the figures are $1.25 and $2.